**`mcp-proxy.anthropic.com` in Claude Code**

`mcp-proxy.anthropic.com` is the proxy through which Claude Code routes traffic for MCP connectors from claude.ai, including connectors that an organization administrator configures. For users authenticated with claude.ai, these connectors are enabled by default. Claude Code stops fetching them when the `disableClaudeAiConnectors` setting is used or when this environment variable is set:

```bash
export ENABLE_CLAUDEAI_MCP_SERVERS=false
```